A shell script at a podcast-editing company takes the key identifier from a customer's reply and hands it straight to the `ant` command-line tool. A teammate reviewing the script asks what happens if the reply contains `@.env` instead of a key ARN.

The `ant` CLI would treat that value as a file name and send the contents of that file. So when registering a customer's encryption key for Enterprise Frontier Safeguards (EFS) through Claude Platform's Admin API, the script should accept only letters, digits, `:`, `/`, `.`, `-` and `_` in the values a customer returns, such as a key ARN, resource name or vault URI.

```python
import re

def check_key_value(value: str) -> str:
    if not re.fullmatch(r"[A-Za-z0-9:/._-]+", value):
        raise ValueError("unexpected character in key value")
    return value
```

Because `@` is outside that set, the check rejects `@.env`.